**Q: I was browsing the fraud-detection skill in Anthropic's anthropics/healthcare repo and found `state-policy/STATES.md`. What is that big table for?**

It is a checklist for scraping state Medicaid policy documents. Each state gets one row with a status box, the index URL that was discovered, a PDF count and notes on access, such as whether curl works or a browser is required. The file describes a loop that picks the first unchecked `[ ]` row, discovers the index URL, scrapes policy-PDF links in Chrome, writes `<state>.json` (the fetch-reference source entry) and flips the box to `[x]`. Every row from South Carolina through the District of Columbia is marked `[x]`, meaning done. South Carolina's row, for instance, lists 11 PDFs and notes that curl works with no login.